**I exported `TRACEPARENT` in my shell, started an interactive Claude Code session, and it didn't join my trace. What did I get wrong?**

The variable isn't the problem; the mode is. Interactive Claude Code CLI sessions ignore an inbound `TRACEPARENT` entirely. `TRACEPARENT` carries W3C trace context, which tells a process which existing OpenTelemetry span to treat as its parent, and only two kinds of run honor it: Claude Agent SDK runs and `claude -p` runs. If you want the work attached to an existing trace, run it in one of those ways. With the Agent SDK, the value is injected for you when `query()` is called while a span is active in your application. Trace export is in beta.